The audit checklist of Anthropic's eval-audit-and-sweep skill asks whether "Full per-task trajectories are saved" and calls this "the single highest-leverage habit for making an eval debuggable". A trajectory here is the raw transcript of a task: every message, every tool call and result, and every error, persisted per task rather than only the final score. When a result is surprising, the transcript shows whether it is a fact about the model or a bug in the eval. The grader's own inputs and outputs should be stored alongside pass/fail, so failures can be spot-checked without re-running.